**Streaming and elapsed time in the Anthropic Go SDK**

The Claude API can deliver a Messages response in two ways. A non-streaming call, `client.Messages.New()`, returns the finished message, and a streaming call, `client.Messages.NewStreaming()`, delivers data as a stream. The Anthropic Go SDK measures time differently for each.

A non-streaming request faces a check before it goes out. The SDK takes the `MaxTokens` value and estimates how long the request could run. An estimate above 10 minutes stops the call locally: nothing is sent, and the caller gets the error `streaming is required for operations that may take longer than 10 minutes`. The caution reflects a network hazard. Some networks might drop connections that sit idle, and a request with a large `MaxTokens` and no streaming can then fail or time out without any response from Anthropic. A request timeout can suppress the error, but streaming is the recommended remedy.

Streams have no default cap on total length. Two 10-minute defaults apply per attempt, one timing out non-streaming Messages requests and one limiting how long the default HTTP client waits for response headers, and neither ends a stream that keeps running past that mark. What a started stream must avoid is silence, since by default it fails after 5 minutes with no data.

Three controls adjust the picture, each with its own reach:

- A context with a timeout limits the entire call, retries included. It is the way to bound a whole stream.
- `option.WithRequestTimeout()` limits a single attempt.
- `option.WithStreamIdleTimeout()` replaces the 5-minute silence allowance, on the client or on one request, and `0` removes it.

```go
client := anthropic.NewClient(
	option.WithStreamIdleTimeout(0), // started streams may stay silent indefinitely
)
```